# Design note: a `sandbox` block for Claude Code, line by line

Claude Code's `sandbox` setting keeps the Bash commands Claude runs apart from your filesystem and network on macOS, Linux and WSL2. Nothing is sandboxed until `enabled` is on, since the object is unset by default. After that, the `filesystem`, `network` and `credentials` sub-objects adjust what sandboxed commands can reach.

```json
{
  "sandbox": {
    "enabled": true,
    "autoAllowBashIfSandboxed": true,
    "excludedCommands": ["docker compose *"],
    "filesystem": {
      "allowWrite": ["/tmp/build", "~/.kube"],
      "denyRead": ["~/.pgpass"]
    },
    "network": {
      "allowedDomains": ["github.com", "*.npmjs.org"]
    }
  }
}
```

| Entry | Effect |
| :- | :- |
| `enabled` | Turns the sandbox on |
| `autoAllowBashIfSandboxed` | Skips most permission prompts for sandboxed commands |
| `excludedCommands` | Runs `docker compose` outside the sandbox |
| `filesystem.allowWrite` | Opens two extra write paths |
| `filesystem.denyRead` | Hides the PostgreSQL password file |
| `network.allowedDomains` | Pre-allows GitHub and npm |

**Keys this block leaves unused.** The object also takes `failIfUnavailable`, `allowUnsandboxedCommands`, `enableWeakerNestedSandbox`, `enableWeakerNetworkIsolation`, `allowAppleEvents`, `allowNestedUserNamespaces`, `bwrapPath`, `socatPath`, `ignoreViolations`, `ripgrep` and the `credentials` object.

**How it combines with other files.** The block can live in any settings file: user, project, local or managed. When an organization's managed settings define `enabled` or `failIfUnavailable`, the managed value is the one that applies. Array keys behave differently. Claude Code merges them across the scopes that the session loads, which means a developer can append entries to a list. An administrator who wants to restrict this uses the managed-only locks, which limit the sandbox settings that developers can change.